**Matching a need to an MCP server sign-in option**

When the only goal is keeping outsiders away from an MCP server that Claude calls, the right choice is an API key, a long password that involves less setup. A server that must also know which person is behind each request needs OAuth, the standard under which every user signs in with their own account. If every tool is safe for anyone on the internet, the server can skip authentication with the no sign-in option. Claude supports exactly these three options: an API key, OAuth, and no sign-in.